**"Always allow actions on this site" in Claude in Chrome**

"Always allow actions on this site" is an option under Settings → Permissions in Claude in Chrome, the browser extension available to all paid plan users. Enabling it gives Claude persistent access to a site, which speeds up multi-page navigation significantly. It is the setting to use when Claude asks for permission on every dashboard page, and it is meant for trusted work tools such as Amplitude and Mixpanel.